Spottercode is the connector included in the ThoughtSpot Spottercode plugin, which the Claude marketplace lists for ThoughtSpot developer documentation. The connector connects to spottercode.thoughtspot.app. It shares its name with the second word of the plugin's title, and it is the first entry under "What's included" on the plugin's marketplace page.